`canStartRecording()` is a method of the recording client (the object returned by `client.getRecordingClient()`) in the Zoom Video SDK for Web. It reports whether cloud recording is available. In the Zoom plugin's recording guide, a false result is treated as meaning that cloud recording is not enabled for the session:

```javascript
const canRecord = recordingClient.canStartRecording();

if (!canRecord) {
  console.log('Cloud recording not enabled for this session');
}
```